The `resources` argument of `client.beta.sessions.create` (Python SDK) is how a Claude Managed Agents session gets a memory store, a public beta collection of text documents that persists across sessions. Here the store is attached for reading only:

```python
session = client.beta.sessions.create(
    agent=agent.id,
    environment_id=environment.id,
    resources=[
        {
            "type": "memory_store",
            "memory_store_id": store.id,
            "access": "read_only",
            "instructions": "Report formatting rules. Check before drafting.",
        }
    ],
)
```

`access` may also be `"read_write"`, which is the default, and `instructions` can be left out. Attaching is a session call, so it uses the `managed-agents-2026-04-01` beta header.